In a `pytest` suite for code that uses the Anthropic Python SDK, `respx` and `pytest-httpx` see the SDK's `httpx2` requests only if `httpx` was aliased to `httpx2` beforehand. Their plugins have already imported `httpx` by the time `conftest.py` runs, so aliasing there misses the window. Move the `httpx2.alias_httpx()` call into a separate module that you write, and have it loaded ahead of them with the `-p` option, replacing `<module>` with its name:

```bash
python -m pytest -p <module>
```